**I'm new to the Claude API and keep seeing "External Storage" among the beta organization endpoints. Is that space Anthropic hosts for me?**

It's the other way round: the bucket is yours. External Storage, which the Claude API represents as the `BetaExternalStorage` object, is a storage bucket that lives in your organization's own cloud account. Anthropic is the one writing to it, and what it writes is inference data. That data comes from each Workspace the External Storage is attached to, so a bucket attached to several Workspaces receives inference data from all of them. You get a `BetaExternalStorage` object back when you call the beta Update External Storage endpoint, `POST /v1/organizations/external_storage/{external_storage_id}`, which renames the storage or clears its name.